**Matching a settings file to its Claude Agent SDK source name**

Settings that a team shares through version control live in `.claude/settings.json`, and the Claude Agent SDK calls that source `"project"`. Local settings that git ignores, hooks being one example, live in `.claude/settings.local.json` under the source name `"local"`. Global settings for the individual user are kept in `~/.claude/settings.json`, known as `"user"`. In Python, these names are the values listed in the `setting_sources` option of `ClaudeAgentOptions`.